Unbilled hours are something a freelancer or consultant can check by asking Claude, provided Bonsai is connected. Hours can also be recorded the same way, attached to a whole project or to an individual task. Bonsai's stated goal is that no billable hour is left unpaid. Both abilities make up the Time tracking feature of the Bonsai plugin in the Claude marketplace.